**Q: I'm pretty new to Linux and use WSL. I tried to open a Claude Code link from my shell and it told me `xdg-open` wasn't found. Did my Claude Code install break?**

The message points to a missing system package. `xdg-open` belongs to a package called `xdg-utils`, which minimal server images, containers, and WSL distributions often leave out. Install it with your distribution's package manager, for example:

```bash
sudo apt install xdg-utils
```

Then run your command again:

```bash
xdg-open "claude-cli://open?repo=acme/payments&q=review%20open%20PRs"
```

That `claude-cli://` URL is a Claude Code deep link, and it should open a new terminal window with the prompt pre-filled. If the command now runs but nothing opens, `xdg-open` may have no desktop environment to dispatch the link to.